**Q: Does the MCP SEP-1319 rule cover only request params, or results too?**

Both. The principle introduced by SEP-1319, the Model Context Protocol (MCP) proposal created on 2025-08-08, applies to every data structure that an RPC method uses as its parameters (`params`) or as its result (`result`). Each of these should be defined as a standalone schema with its own name, and the RPC method definition then refers to that schema instead of spelling out the structure. For example, the parameters of `tools/call` become the named schema `CallToolRequestParams`, which `CallToolRequest` references. SEP-1319 is Final and kept as a historical record, so check the current MCP specification for present requirements.